Suppose a developer drops a larger Claude model from consideration because its tokens cost twice as much as those of the tier below. Anthropic's runs on one coding subset show how misleading that can be. At `low` effort, such a model equaled the lower-tier model running at default effort, and the gap per solved task was roughly 7%. Rankings like this appear only when each candidate, including the larger model at reduced effort, is run on real application traffic and priced in cost per completed task.